**`error` as a type check in Claude Platform OAuth handlers**

`error` should be tested for being a string before code trusts it at the PAR (pushed authorization request), token, or revocation endpoint of Claude Platform OAuth (beta). When the test fails, decide by HTTP status. Most revocation refusals are HTTP 400 with JSON `error` and `error_description`. The status-only ones might not be JSON, and if they are, `error` holds an object. In Python:

```python
import json

def oauth_error(body_text):
    try:
        body = json.loads(body_text)
    except ValueError:
        return None  # handle by HTTP status
    error = body.get("error") if isinstance(body, dict) else None
    return error if isinstance(error, str) else None
```